**How to encode a signature policy in your own Python verifier**

A self-maintained verifier for the Access Transparency log (beta, Compliance API) must decide which keys to load and which signatures a checkpoint, the log's signed summary, has to carry. This sketch handles both for a checkpoint just fetched. The cryptographic check itself is left to your code.

```python
from datetime import date

PUBLISHED = {
    "1dff5fe420d49743fe444a04fc17f818eea856699dec2ebbc24df15602c74a58",  # ECDSA P-256
    "acf4766bb0f726acbfadbd97c1234eaafdc2ff8442dbc7e56f4b8ac8528d336a",  # ML-DSA-65
}
SUPPORTED = {"ecdsa_p256_sha256", "ml_dsa_65"}

def usable_keys(log_keys):
    for key in log_keys:
        if key["algorithm"] not in SUPPORTED:
            continue
        if key["fingerprint"] in PUBLISHED:
            yield key

def required_algorithms(today):
    needed = {"ecdsa_p256_sha256"}
    if "ml_dsa_65" in SUPPORTED and today >= date(2027, 2, 12):
        needed.add("ml_dsa_65")
    return needed
```

1. **Pin the fingerprints.** `PUBLISHED` holds the two full SHA-256 fingerprints from Anthropic's published key fingerprints table. The code trusts the `fingerprint` field for brevity; it is the SHA-256 of the DER public key, so you can recompute it from `public_key`.
2. **Filter by algorithm first.** `usable_keys` takes the `log_keys` array from `GET /v1/compliance/transparency_log/keys` and drops unsupported types, so their `verifier_key` is never parsed. Have this in place before February 5, 2027: the ML-DSA-65 key starts signing then, and `log_keys` lists it once it does. Remove `ml_dsa_65` from `SUPPORTED` if you cannot verify it.
3. **Tighten by date.** With ML-DSA-65 support, both signatures are required, except that a checkpoint lacking the ML-DSA-65 one is accepted before February 12, 2027.
4. **Escalate failures.** A checkpoint that does not pass the signature check is a verification failure. Send a report to your Anthropic account representative or Anthropic support (https://support.claude.com).